**`advisor_tool_result`: the return path of the advisor tool**

`advisor_tool_result` is the block that delivers the advisor model's response to the executor, the model doing the task, when the Claude API's advisor tool (beta) is called. The executor receives the advice text alone, without the advisor's thinking, and continues generating informed by it. Your application finds the same block in the response's `content`, spelled `Content` in the C# and Go SDKs.